**CLAUDE.md files and hooks at several levels**

CLAUDE.md files (persistent instructions for Claude) and hooks (actions run at lifecycle events) are additive in Claude Code. When they exist at the personal, project, and organization levels, all of them apply, although certain settings can disable some hooks. If instructions in two CLAUDE.md files conflict, Claude may follow either one, so keep them consistent with each other.